**Folder modification time as a fallback version**

The modification time of a plugin's folder can stand in for a version number in Claude Desktop on 3P. This applies to organization plugins that an administrator copies into the system-wide `org-plugins/` directory, and only when the plugin lacks the file that normally declares its version for updates. If that file is present, its `version` string is what an administrator changes to roll out a release. The file is `version.json`:

```json
{"version": "1.2.3"}
```